**Where `defer_loading` goes in the browser toolset**

`defer_loading` is a per-member setting for `browser_toolset_20260801`, the Claude API's browser use tool. It belongs inside `configs`, in the value for each member tool, and all enabled members have to share one value. Placing it on the toolset entry itself is rejected with `invalid_request_error`, so this entry fails:

```json
{ "type": "browser_toolset_20260801", "defer_loading": true }
```

Enabled members with differing values trigger the same error.